The job-post-builder skill in Anthropic's Small Business plugin describes the merge question, which Claude asks before adding anything to a user's existing document, as "Short, specific about what is missing, and easy to decline." Its samples share one pattern. Each begins by noting what the document already contains, goes on to name the absent parts, and ends with a choice, as in the job post sample: "Want me to add those, or keep it to your current format?"